**Removing a conversation from view in Claude**

To stop a conversation from appearing in the history shown in Claude, a user on a Team or Enterprise plan can delete that chat. The effect is on what the user sees in the product. Anyone asking whether the data is gone everywhere should know that Anthropic retains data in backend systems too, under retention terms that the Anthropic Privacy Center describes separately from chat deletion on these plans.